**Q: Is there any platform where Claude's client-side fallback is already out of beta? Maybe Bedrock or the first-party API?**

No. Client-side fallback, the SDK middleware that retries a refused request on the models you list, is a beta everywhere it's offered. That covers seven platforms:

- Claude API
- Claude Platform on AWS
- Amazon Bedrock
- Amazon Bedrock (bedrock-runtime)
- Microsoft Foundry
- Claude Models on Google Cloud (Anthropic managed)
- Claude Models on Google Cloud (Google managed)

So both Bedrock options and the Claude API support it, each with beta status. The middleware also acts only on calls to a beta Messages method, such as `client.beta.messages.create`, and calls outside the beta namespace pass through untouched.